# Troubleshooting: sessions wait and the Claude Code self-hosted orchestrator isn't starting runners

**Applies to:** Claude Code self-hosted environments (public beta, Team and Enterprise plans) that use the autoscaling orchestrator, which calls your `spawn-runner` hook to start runners. Every series below carries the prefix `claude_code_self_hosted_orchestrator_`.

**Locate the waiting sessions.** `queue_pending_sessions` shows spawn requests that can be claimed at this moment. `queue_backing_off_sessions` shows requests sitting in retry backoff because the hook failed in a retryable way. `queue_circuit_broken_sessions` shows sessions that are blocked from spawning.

**If the hook is failing,** read `spawn_hook_failures_total{cause}`, available on Claude Code v2.1.341 or later. The cause is one of `exit_code`, `timeout`, `signal`, `exec_error`, `session_refused`, or `setup_error`. For timing, the `spawn_hook_duration_seconds` histogram shows how long hooks take.

**If the hook succeeds but progress is slow,** compare `spawn_hook_slots_busy` with `spawn_hook_slots` (v2.1.348 or later). Once all slots are occupied, the orchestrator holds off polling for sessions until one frees up. The total number of slots comes from the `--hook-concurrency` flag.

**If Anthropic stopped trying,** `sessions_given_up_total{cause}` (v2.1.328 or later) rises each time it gave up starting a runner for a session. The causes are `lease_expiry`, `retries_exhausted`, and `hook_declined`. Add the values across orchestrator instances with `SUM`.

**If you fixed the cause and `queue_circuit_broken_sessions` is still above zero,** the gauge is working as designed. A blocked session doesn't clear when the underlying fault does. It is released in one of two ways:

1. A user sends the session a new message.
2. An Owner retries it from the environment's **Activity** tab.

**Prevention:** alert whenever `queue_circuit_broken_sessions` is above zero.